Archive, as applied to an agent in Managed Agents (beta), is a terminal state. After `client.beta.agents.archive` (Python and TypeScript) or `client.Beta.Agents.Archive` (Go) runs, the agent is read-only and new sessions cannot reference it. Sessions that already exist keep running. No unarchive operation exists to bring the agent back. The underlying request is a `POST`:

```
POST /v1/agents/{agent_id}/archive
anthropic-beta: managed-agents-2026-04-01
```